Uploads and downloads of memories carry on the same way whichever deletion mode a self-hosted Claude Managed Agents worker (beta) uses. The mode changes one thing: whether the agent's local file deletions are passed on to the memory store. There are three choices, `"enabled"`, `"log_only"` and `"disabled"`, which Go code writes as `environments.MemorySyncDeletionsEnabled`, `environments.MemorySyncDeletionsLogOnly` and `environments.MemorySyncDeletionsDisabled`. You pick one through an `EnvironmentWorker` option called `memory_sync_deletions` in the Python SDK, `memorySyncDeletions` in the TypeScript SDK and `MemorySyncDeletions` in the Go SDK.